**Scope on a Claude API key: one workspace or the organization. What actually changes?**

For a personal or service account Developer API key, scope changes where the key works and what requests must include.

A key scoped to one workspace works only there. It also stops working when its owner loses access to that workspace or when the workspace is archived.

A key scoped to the organization works in several workspaces, so every Claude API request has to name one. Requests do that with the `anthropic-workspace-id` header. Admin API requests refuse that header, so leave it out of those. With a key scoped to one workspace, the header is optional, but if you send it, it must name the key's own workspace.